**`new_tab`, `list_tabs`, `switch_tab`, `close_tab`: the success result**

Each of these four members of the Claude API's browser use tool (`browser_toolset_20260801`) has the same result format when it succeeds: exactly one `browser_state` block, with no text and no image beside it. `browser_state` is the content block in which your application reports the open tabs, and the API renders from it the text that Claude reads. After a successful `switch_tab` to `tab-2`, the block could be:

```json
{
  "type": "browser_state",
  "tabs": [
    { "tab_id": "tab-1", "title": "Documentation", "url": "https://example.com/docs" },
    {
      "tab_id": "tab-2",
      "title": "Pricing",
      "url": "https://example.com/pricing",
      "active": true
    }
  ]
}
```